**Q: My MCP server runs a long task and needs to ask the user something halfway through. What am I obliged to send?**

Model Context Protocol SEP-2322 (Multi Round-Trip Requests, Final, created 2026-02-03) covers this in its persistent workflow, the one built on Tasks, and sets two server rules. Your server MAY answer `tasks/get` by reporting that the task's state is `input_required`. While the task is in that state, it MUST include an `inputRequests` field in its `tasks/result` response. That field is a map of the requests the client should fulfill, such as an `elicitation/create` form.

The status and the questions therefore travel separately: `tasks/get` signals the state and `tasks/result` carries the requests. The SEP is a historical record of the accepted design, and the current MCP specification holds the authoritative requirements.